**Q: For row limits in a data-explorer playground, it's a text box where you type a number, right? And what about sort order?**

Not a text box. The data-explorer template in the Playground plugin for Claude Code recommends a slider for limit/offset, and its example is a result count of 1–500. Ordering uses a pair of controls, a dropdown plus an ASC/DESC toggle, with "order by column" as the example: the dropdown picks the column and the toggle sets ascending or descending direction. These recommendations are part of the template's table of control types by decision, which guides Claude when it builds a playground, a self-contained HTML page with controls, a live preview and a copyable prompt.